After a car search turns up matches, a shopper can look more closely at them inside Claude. Dealer details, safety information, full vehicle specifications and photos described as high-quality are all available for exploring the matching listings. These four kinds of content are what the Claude marketplace page promises for CarGurus, the plugin whose tagline is "Find, buy, and research cars."